For an architecture diagram of a hotel chain's guest-messaging bot, a developer must label who holds stored Claude Opus 5.6 data on each possible provider. She has penciled "none" beside the cloud providers.

That label is wrong. Claude Opus 5.6 is a Covered Model, requiring 30-day data retention unless the organization qualifies to use it with zero data retention, and the requirement applies wherever Covered Models are offered. What changes between platforms is who handles the retained data:

| Platform | Retained data |
|---|---|
| Claude API | Handled by Anthropic |
| Claude Platform on AWS | Handled by Anthropic |
| Amazon Bedrock | Stays in the cloud provider's environment |
| Google Cloud's Agent Platform | Stays in the cloud provider's environment |

On Amazon Bedrock and Google Cloud's Agent Platform, the steps to enable retention are in each platform's own documentation.